The onboarding skill welcomes and sets up a new user of Claude for Financial Advisors, the Claude Cowork plugin of ready-to-run workflows for advisors. It gets to know the advisor's firm and learns the advisor's day-to-day pain points and tech stack. It also walks the advisor through connecting their tools. The plugin's workflows draw live data from those tools through third-party connectors.